**Q: What does the actual Claude API call look like for scoring sentiment or classifying text into JSON with a tool? Python, please.**

The Claude Cookbook's recipe on extracting structured JSON with tool use (April 3, 2024) sends the same request for both tasks through the Anthropic Python SDK:

```python
from anthropic import Anthropic

client = Anthropic()
MODEL_NAME = "claude-haiku-5-5"

response = client.messages.create(
    model=MODEL_NAME, max_tokens=4096, tools=tools, messages=[{"role": "user", "content": query}]
)
```

Four arguments are involved. `model` is `claude-haiku-5-5` and `max_tokens` is 4096. `tools` is your list of tool definitions, each with an `input_schema` describing the JSON you want. `messages` holds one user message, whose content `query` contains the text to analyze and the instruction to use the tool.